**Decision guide: which append-only beta can you use with preserved thinking?**

Under preserved thinking, Claude's earlier `thinking` blocks are replayed and checked against the conversation that preceded them. An append-only form expresses a change by adding to the conversation instead of rewriting what was already sent. Some history changes have no such form by default, and two newer betas supply one: on-demand compaction (`compact-2026-09-04`) and defining a tool inside a message (`inline-tools-2026-09-15`). By-reference tool changes, under the beta `mid-conversation-tool-changes-2026-07-01`, are a related option for tools.

**You need to shorten a long history.** Consider on-demand compaction. Its append-only form leaves thinking in the kept turns valid, and it is offered on the Claude API, Claude Platform on AWS, Google Cloud Vertex AI, Microsoft Foundry and Claude in Amazon Bedrock (`bedrock-mantle`). Confirm your model for your platform too, because the model lists vary.

**You need to change tools mid-conversation.** The documented platforms are these:

| Platform | `inline-tools-2026-09-15` | `mid-conversation-tool-changes-2026-07-01` |
|---|---|---|
| Claude API | Documented | Documented |
| Claude Platform on AWS | Documented | Documented |
| Claude Models on Google Cloud (Anthropic managed) | Documented | Documented |
| Microsoft Foundry | Documented | Documented |
| Claude in Amazon Bedrock (`bedrock-mantle`) | Not listed | Documented |
| Google Cloud Vertex AI | Not listed | Documented |

The two Google rows are separate offerings. A team on Vertex AI has documented by-reference changes, while inline tool definitions are listed only for the Anthropic-managed offering.

**The beta you need is missing.** Without `compact-2026-09-04` or `inline-tools-2026-09-15`, the matching change goes back to having no append-only form. Either measure what the edit does to your conversations and decide whether to accept it, or freeze the content and replay it unchanged.